**We already run CloudTrail. Can it tell us about new Safety Cases?**

*Would rather reuse it than switch on notifications for the Case bucket itself.*

It can, and leaving the bucket alone is the recommended choice: for Enterprise Frontier Safeguards (beta) on Amazon S3, Anthropic doesn't recommend changing the bucket's own notification settings. Turn on AWS CloudTrail data events for `review-cases/` and `review-notices/`, the prefixes holding Safety Cases and Safety Notices. Then match both `PutObject` and `CompleteMultipartUpload` in an Amazon EventBridge rule. Anthropic can overwrite a case file, so expect repeat matches and read `status` in the file.

The alternative is a recurring job that lists the two prefixes with `ListObjectsV2`, compares each list with the previous run's and alerts on every new object.